**Personal keys end at removal**

Personal keys are Claude Platform API keys that carry the permissions of their linked user account. Their validity depends on that user remaining in the organization. Once the user is removed, for instance through the Admin API's member management, the personal key stops working. Other key types follow other rules: a service account key survives the removal of the user who created it, and a workspace API key outside the Claude Code workspace continues to work.